Sometimes a PHP application needs one Claude API client to use a particular OpenTelemetry tracer provider that the code has already built. The Anthropic PHP SDK accepts that choice when the client is constructed: put the provider in an array under the key `tracerProvider`, and pass the array as the named argument `openTelemetry`.

```php
use Anthropic\Client;

$client = new Client(openTelemetry: ['tracerProvider' => $tracerProvider]);
```